# How Claude Code reports session state

A running Claude Code session has several audiences: other sessions, remote clients and the person at the keyboard. Versions 2.1.235 and 2.1.236 of Anthropic's coding tool changed what each of them is told.

Other sessions communicate through `SendMessage`, which carries messages between Claude Code sessions. Two kinds of silent loss were removed. From 2.1.235, a message too large for cross-session delivery is refused up front, where it had been dropped silently. From 2.1.236, once a rapid burst would exceed what the receiving session's inbox accepts, further messages to that session are refused up front. Earlier, they were reported as sent while being dropped.

Version 2.1.236 also gave `SendMessage` the `notify_when_idle` option on macOS and Linux. A session uses it to ask another Claude Code session on the same machine for one notice when that session next goes idle. The option is opt-in and one-shot, and it involves no polling.

Remote Control connects a session to clients such as phones and claude.ai/code. In 2.1.236 it began marking a session offline within seconds when the CLI exits or its terminal closes. One release earlier, in 2.1.235, the `claude rc` command started applying the same enterprise-gateway availability check that interactive startup applies.

For people who use a screen reader in VS Code, 2.1.236 added support for the transcript. Replies, permission requests, errors and status changes are announced live, and per-turn heading navigation lets the user move through the conversation.